**Q: When writing design guidance for Claude, which areas are worth prompting for, and why those?**

Anthropic's core insight, from its November 12, 2025 article "Improving frontend design through Skills", is to think about frontend design the way a frontend engineer would. The more closely an aesthetic improvement maps to frontend code that can actually be implemented, the better Claude can execute it. Working from that idea, Anthropic identified four areas where targeted prompting works well: typography, animations, background effects and themes. What they share, in Anthropic's view, is that each translates cleanly into code Claude can write. The article proposes gathering such guidance into a frontend design skill, a document Claude loads on demand.